An internal gateway at a furniture manufacturer strips unfamiliar HTTP headers. The developer of its cut-list optimizer worries that a special opt-in header will be lost, blocking Claude from running calculations in a sandbox.

The gateway can stay as it is. None of the three current versions of the Claude API's code execution tool requires an `anthropic-beta` header: not `code_execution_20250825`, not `code_execution_20260120`, not `code_execution_20260521`. An entry in the `tools` list is enough:

```python
tools=[{"type": "code_execution_20260521", "name": "code_execution"}]
```

Every model that supports code execution accepts all three types. Acceptance differs from full function on Claude Haiku 4.5, where the two newer versions behave like `code_execution_20250825`. If an older service at the company still sends a legacy code execution beta header, that is fine too, as those headers remain valid opt-ins.